Kwame's research agent splits a market survey into parallel pieces and hands them to subagents. He can't see how many were launched or when each one finished, so he has been guessing from timestamps in the final output.

The Claude Agent SDK has two hooks for this, and both work in Python and TypeScript. A hook is a callback that runs on an agent event. `SubagentStart` fires on subagent initialization and suits tracking parallel task spawning. `SubagentStop` fires on subagent completion and suits aggregating results from parallel tasks.

In Python, Kwame registers a logging callback for each event:

```python
async def log_event(input_data, tool_use_id, context):
    print(input_data["hook_event_name"])
    return {}

options = ClaudeAgentOptions(
    hooks={
        "SubagentStart": [HookMatcher(hooks=[log_event])],
        "SubagentStop": [HookMatcher(hooks=[log_event])],
    }
)
```

With no matcher pattern, the callback runs for every occurrence of each event.